On a Mac where Claude Desktop on third-party (3P) opens to the standard claude.ai sign-in screen, check how many profiles the device has for the app. Having two, one for the user and one for the machine, is a common cause of the configuration not being read. The one to keep is the machine profile. It should first receive any keys still needed from the user profile, and the user profile is removed afterward.